**Release briefing: shipping or updating a Zoom Meeting SDK app on Electron**

This briefing collects the points that bear on release readiness from the Meeting SDK Electron preflight runbook, which ships in the partner-built Zoom plugin of Anthropic's knowledge-work-plugins repository.

**Names may have changed.** The runbook warns that SDK and API names can drift by version. Before release, current names should be validated against the docs or the raw-docs. The official documentation it lists is https://developers.zoom.us/docs/meeting-sdk/electron/, and the raw docs in the repository are at `raw-docs/developers.zoom.us/docs/meeting-sdk/electron/` and `raw-docs/marketplacefront.zoom.us/sdk/meeting-sdk/electron/`.

**Version enforcement is quarterly.** Ahead of release updates, the quarterly version enforcement windows should be checked again.

**Custom UI depends on a stable base.** The advice is to pick the default/full UI at the outset and to move to a custom UI after join/start is stable. A team whose join/start flow is still unreliable would, by that advice, stay on the default UI.

**Three quick probes show whether the basics work.**

1. Init/auth succeeds before a join or start attempt is made.
2. On the target platform, the join/start flow completes once and without stale state.
3. Audio, video and share, the core media controls, respond to the expected events.

**Exit paths are checked too.** The app should leave the meeting and release SDK resources cleanly. Listeners and subscriptions should be removed during component or app teardown. The runbook groups these two items with the version check under a single heading on cleanup and upgrade posture.